A mid-conversation system message is an entry in the Claude Messages API `messages` array whose `role` is `"system"`. It lets a developer change Claude's system instructions partway through a conversation without invalidating the cached prefix, meaning the earlier part of the prompt that prompt caching has already stored. The developer appends a `{"role": "system"}` message to `messages` at the point where the new instruction should start to apply. The feature works on supported models such as `claude-opus-5-6` and `claude-sonnet-5-6`.